**I assumed Unstructured Transform was basically a PDF-to-text converter. Is that right?**

No, it covers more on both the input and the output side. According to its listing in the Claude marketplace, the Unstructured Transform plugin accepts PDF, Word, PowerPoint, Excel, HTML, email, scanned images and about 70 other formats. Plain text is only one of four output forms: it can also return the content as Markdown, as element-level JSON, or as HTML. The listing describes that output as something an agent can act on immediately. A slide deck or a spreadsheet is therefore as valid an input as a PDF.